At the attach step, `already_registered` has a remedy that depends on which request field failed. This concerns the Admin API request that attaches External Storage (customer-owned storage, Enterprise Frontier Safeguards beta) to a workspace. For `safeguards_storage` on Amazon S3, use the same fix as at activation, which can end in registering a newly named bucket with its own key and roles. For `transcripts_storage`, contact your Anthropic account team. Do likewise if the error says storage can't be attached for transcripts yet.